Priya runs IT for a regional logistics firm, and her director has just told her that the whole company will be getting Claude. She has a list of worries scribbled on a notepad: who can log in, what rules apply, how much it will cost, and how to get people to actually use it. She has been searching for each answer separately.

Claude Academy has a page made for her position, titled "Set up and govern Claude." It gathers admin resources for rolling Claude out to an organization under four themes: identity, governance, spend, and enablement. Those four line up with her notepad. The page has a "Start here" area with a guide, a course and adoption advice, a "Learn more" list of guides and articles, and a "Reference" list of Help Center articles, so Priya can begin there instead of hunting topic by topic.